**Q: I already hold an OAuth access token for a protected MCP server. Does it belong in the toolset or somewhere else in my Claude request?**

It belongs with the server definition. In the Messages API's MCP connector (beta), which connects Claude to remote Model Context Protocol servers, authentication is a connection detail, so it sits in the `mcp_servers` array. The connector supports OAuth Bearer tokens, and you pass yours as the `authorization_token` string in the entry for that server:

```json
{
  "type": "url",
  "url": "https://example-server.modelcontextprotocol.io/sse",
  "name": "example-mcp",
  "authorization_token": "YOUR_TOKEN"
}
```

The `mcp_toolset` entry in `tools` has a different job: choosing and configuring tools. For a server that doesn't require a token, you can omit `authorization_token`.